**A browser tab popped open when I tried to authenticate `ant` in my terminal, and it wanted me to pick a workspace. Is that normal? Do I copy a token somewhere afterwards?**

That is the expected flow for the Claude Platform sign-in, and there is nothing to copy. The whole thing starts from one command:

```bash
ant auth login
```

It opens your browser. The first time through, you select an organization, if you belong to more than one, and after that a workspace. Once the sign-in completes, the `ant` CLI and the Anthropic SDK both pick up those credentials by themselves. There is one exception to watch for: that automatic use of your sign-in applies only while the `ANTHROPIC_API_KEY` environment variable is not set.